**Lecture notes: an agent that fixes typos in an open-source project**

Consider a weekly job on Claude Managed Agents (beta) that corrects spelling in a public repository and proposes the fixes as a pull request. The job needs code to edit and a way to propose changes. A `github_repository` session resource covers the first need by mounting the repository in the sandbox. The GitHub MCP server, declared on the agent, covers the second.

Assume the GitHub-enabled agent and an environment already exist. One Python SDK call joins them to the repository:

```python
session = client.beta.sessions.create(
    agent=agent.id,
    environment_id=environment.id,
    resources=[
        {
            "type": "github_repository",
            "url": "https://github.com/org/repo",
            "mount_path": "/workspace/repo",
            "authorization_token": "ghp_your_github_token",
        },
    ],
)
```

**Point 1: public does not mean writable.** Remove `authorization_token` and the clone still succeeds, as do the agent's local commits. The job then breaks at `git push`. An agent that pushes needs the token regardless of repository visibility.

**Point 2: the path is predictable.** `mount_path` picks a directory under `/workspace`. Left out, it defaults to `/workspace/<repo-name>`. For a repository called `repo`, the default and the explicit value above happen to be the same directory.

**Point 3: the repository can bring instructions.** If the project keeps a style-guide skill in `.claude/skills` at its root, mounting loads it. Discovery happens once per session, based on what was checked out at session start, so a skill that the agent edits midway is not discovered again in that session.

**Point 4: repeat runs benefit from caching.** Mounted repositories are cached, so the following weeks' sessions on this repository start faster.